# Worked example: exit code 127 from a status line script on macOS or Linux

An administrator deploys a status line for Claude Desktop on third-party (3P). The status line is the single line of organization text above the message box, printed by the program set in the `sessionStatusLine` key. The script calls a made-up in-house tool, `budget-report`, installed in `/opt/example/bin`:

```sh
#!/bin/sh
budget-report
```

It works in the administrator's own terminal, yet a user on a Mac sees no line.

**Reading the log.** The administrator searches `main.log`, in the logs directory on the user's device, for `sessionStatusLine`. The match contains `ended with exit code` and the number 127. Claude Desktop hides the line for every exit code except 0, and it does so even when the program managed to print a line first. On macOS and Linux, 127 has a specific meaning: one of the commands that the script runs wasn't found.

**Finding the command.** Log entries never carry the program's output, so they can't show the shell's error message. The administrator opens a new terminal window and runs the script with the working directory and `PATH` that Claude Desktop uses:

```bash
cd /
echo '{"session_id":"test","cost":{"total_cost_usd":1.24}}' | env -i HOME="$HOME" PATH=/usr/bin:/bin:/usr/sbin:/sbin /opt/example/bin/status-line
echo "exit code: $?"
```

This run shows the shell's own complaint about `budget-report`, because `/opt/example/bin` isn't among the four folders in that `PATH`.

**Fixing the script.** Each tool should be called by its full path:

```sh
#!/bin/sh
/opt/example/bin/budget-report
```

Running the three test commands again confirms whether the script now prints its line and exits with 0.